Wei guessed ten cents for a market research run, and the agent paused at that limit with the brief unfinished. He would like to grant more money without starting again.

A Claude Managed Agents session that was created with a budget can have its cap raised, lowered or removed with `sessions.update`. In the Python SDK (`anthropic>=0.121.0`), the update accepts the same `budget` shape as creation:

```python
import anthropic

client = anthropic.Anthropic()
client.beta.sessions.update(
    session.id,
    budget={"type": "limit", "max_list_cost": {"currency": "USD", "amount": "500"}},
    betas=["managed-agents-2026-04-01"],
)
```

Here `session` is Wei's paused session, and "500" is in cents, meaning $5. Raising `max_list_cost` above the consumed cost resumes the interrupted turn with no follow-up message. Lowering it to at or below what was already spent is rejected with a 400. A session created without a budget cannot gain one this way.